# Three boundaries that decide whether Inference hooks apply

Inference hooks hold a request until an organization's AI security server returns allow or deny. Whether a given model call passes through them depends on three questions, asked in order.

**First, the organization.** The feature belongs to Claude Enterprise. API access through a Claude Platform organization is out of scope, and neither Amazon Bedrock nor Google Cloud offers it. Setting it up takes the `organization:manage` permission, held only by the Owner and Primary owner roles.

**Second, the product.** Within an eligible organization, one hook spans all Claude products. The list includes, without being limited to, claude.ai, Cowork, Claude Code, Claude for Microsoft 365, Claude Tag and Claude in Chrome, on the web, in desktop or mobile apps, in the CLI or in Slack. File checks (beta) have a smaller reach.

**Third, the origin of the call.** Governed requests are the inference requests behind a user's conversation or session. Some features that Anthropic runs for the organization make their own model calls, which are not sent to the endpoint; the organization gets their results without their transcripts. These features include:

| Feature | Not sent | Governed counterpart |
| --- | --- | --- |
| Claude Approvals (beta) | Pull request content, classifier prompts and tool calls, including repository-defined custom classifier runs | None listed |
| Code Review (research preview) | Reviews of GitHub pull requests | `/code-review` run locally in Claude Code |
| Claude Security scans (beta) | Hosted scans of connected repositories | A session opened to fix a finding; the Claude Security plugin in Claude Code |
| Smart reports | Calls that build the report | What the user types or uploads when creating one |